`builtinToolPolicy` and `disabledBuiltinTools` set the minimum for users' web tool settings in Claude Desktop on third-party (3P). With `WebSearch` or `WebFetch` set to `"ask"` in `builtinToolPolicy`, the user chooses **Always ask** or **Blocked**, next to the line **Restricted by your admin**. With the tool in `disabledBuiltinTools`, it has no row to set. The **Web fetch** row stays while Web Fetch is routed through the organization's own MCP server. A tool removed from one part of the app keeps its **Plugins** page row and loses its **+** menu row in that part.